A company that already uses the Claude API may wonder why its uploaded files, skills, batches and Managed Agents resources are absent once it starts calling Anthropic's service through a Google Cloud project. Those items stay in the organization that held them before, and workspaces and Console settings are not brought across either. The cause is that setting up Claude Models on Google Cloud (Anthropic managed) produces its own, separate Anthropic organization.